`web_search_20260318` is a version of the web search tool in Claude Platform's beta Messages API (POST `/v1/messages`). Its definition has `type: "web_search_20260318"` and `name: "web_search"`, plus nine optional fields: `allowed_callers`, `allowed_domains`, `blocked_domains`, `cache_control`, `defer_loading`, `max_uses`, `response_inclusion`, `strict` and `user_location`.

```json
{
  "type": "web_search_20260318",
  "name": "web_search",
  "max_uses": 3,
  "allowed_domains": ["example.com"]
}
```